Claude Managed Agents supplies a ready-made agent harness, running on managed infrastructure, for developers on Claude Platform. It is best for complex, long-running agents, whereas the Messages API is best for single-turn responses and low-level control. Anthropic operates the tool loop and the multiagent orchestration. State lives in sessions, which retain history and files on the developer's behalf. For the sandbox, there is a choice between a Linux container hosted by Anthropic and a self-hosted sandbox.